**Q: I always thought a ZDR organization gets an error from the Claude API if it touches a feature that stores data. Can I treat that as my guardrail?**

No. Under legacy zero data retention (Legacy ZDR) and Enterprise Frontier Safeguards ZDR (EFS ZDR, in beta), you can't count on the Claude API to block a feature marked "No" in the feature eligibility tables. Unless the table's Details column says otherwise, whatever data that feature handles sits outside your ZDR arrangement and follows the retention policy documented for the feature.

The Files API (`/v1/files`) is one example. It is marked "No" for ZDR, and files are kept until they are explicitly deleted or reach their configured expiration. Check each feature's row, including Details, before you use it.